A farm-equipment dealer network is choosing where to host a parts-lookup assistant, and one requirement is that unfinished Claude turns can be picked up again. The shortlist includes Amazon Bedrock.

The feature is Resumable Messages (header `resumption-2026-10-08`), in beta on every platform that offers it:

| Platform | Restrictions |
| --- | --- |
| Claude API | None listed |
| Amazon Bedrock | Not available in AWS GovCloud |
| Amazon Bedrock (`bedrock-runtime`) | InvokeModel only, not Converse; not available in AWS GovCloud |
| Claude Platform on AWS | None listed |
| Claude Models on Google Cloud (Anthropic managed) | None listed |
| Claude Models on Google Cloud (Google managed) | None listed |
| Microsoft Foundry | None listed |

Bedrock stays on the shortlist outside AWS GovCloud. If the assistant goes through `bedrock-runtime`, its calls must use InvokeModel.